**Worked example: a recruiter paid per placement**

An attorney using the employment-legal plugin from Anthropic's claude-for-legal repository invokes the worker-classification skill with a description attached:

```
/employment-legal:worker-classification
Is our recruiter contractor arrangement okay? She works exclusively for
us, sets her own hours, uses her own laptop, project fee per placement.
```

The description is optional, and the bare command leads the skill to ask for details. Questions like "how should we classify this person" or "is this a vendor or a temp" call for the same skill.

This request already covers exclusivity, schedule, equipment and method of pay. The skill tells Claude to extract details given upfront and to ask only about the gaps, without re-asking what was provided. It also has Claude load the jurisdictional footprint and the escalation table from `~/.claude/plugins/config/claude-for-legal/employment-legal/CLAUDE.md`.

Suppose the recruiter has already been working under these terms. The skill is prospective only, and it regards classifying an existing arrangement as a liability assessment rather than a planning exercise. The remediation implications it names are back pay (overtime, meal/rest premiums), unpaid employer-side payroll tax, denied benefits eligibility, unemployment and workers' comp back-exposure, state penalties (PAGA in California) and IRS § 530 relief analysis. In a strict-test jurisdiction where the work is ongoing, letting it continue another day adds exposure as well.

If the attorney is offered the option to continue and replies "I guess", the skill tells Claude to re-prompt, because a hesitant reply does not pass the gate. Only an explicit "proceed anyway" or equivalent instruction does. The skill reserves that override for forward-looking planning, such as asking how the arrangement should be thought about if it were structured fresh today, and only when the attorney has a separate plan for the remediation question.